**Basic RAG retrieval scores**

Basic RAG, the baseline retrieval augmented generation pipeline in the Claude Cookbook guide "Retrieval augmented generation" (July 2, 2024), was scored on 100 evaluation questions in the guide's recorded run. Its retriever reached an average precision of 0.4283, an average recall of 0.6592 and an average mean reciprocal rank (MRR) of 0.7367. The guide's recorded numbers came from a run in which Claude 3 Haiku generated answers and Claude 3.5 Sonnet judged them, so repeating the evaluation on current models may produce different absolute values.